Six months after launching its Claude integration, an invoicing company adds a way to send payment reminders. Devika, who maintains the integration, starts drafting a release plan and an email asking every customer to update what they installed.

If the new capability is a tool on the company's remote MCP server, she needs no new plugin release. A Claude plugin's MCP connector points at a remote server that the developer builds and hosts, and the plugin references that server by URL. The tools live on the server, so any tool added there later reaches every plugin that references the server.

Devika adds the reminder tool to the hosted server and leaves the plugin as it is. If the company ships more than one plugin pointing at that same server, each of them gets the new tool too.